Sometimes a person watching a Claude agent needs a code snippet or other verbatim text before the task finishes. A status line built from progress updates, which are Claude's brief notes between tool calls shown through the beta `thinking.display` value `"updates"` on the Messages API, holds summarized text and suits reporting what was found and what is next. For word-for-word delivery in the middle of the work, give Claude a custom tool whose job is to send a message.